The server certificate on a furniture maker's tunnel is close to expiring. The tunnel links an order-status MCP server to Claude and was installed with programmatic access. The developer thinks he must edit the `setup` service, since its command holds the `init` arguments.

No edit is needed in a Docker Compose deployment of MCP tunnels on Claude Platform (research preview). From inside `mcp-tunnel/`, he runs:

```bash
docker compose run --rm setup renew-cert --output=dir:/data
```

The arguments given on the command line replace the `setup` service's `command`, meaning the `init` arguments, while its `entrypoint` is kept. The container therefore executes:

```bash
/setup renew-cert --output=dir:/data
```

The tunnel's proxy polls `tls.cert_file` and reloads the renewed certificate automatically, so he does not restart anything afterward.